A game-engine plugin lets hobbyist modders describe a mechanic to Claude and receive a script. The developer notices that people also use it to write web scrapers, quest dialogue, and long essays on level design, and it delivers all of them.

In Claude Platform's terms, that output is open-ended: end customers (your own customers) can get Claude to produce almost anything, such as code, essays, or a video of any scene. The instructions are open-ended too, since modders type their own requests. A coding assistant where people ask for anything and get the code Claude writes is the standard example of this combination, and it is promptable. The plugin belongs in the same class. If the developer offers Enterprise Frontier Safeguards (EFS) with it, each end customer has to be eligible for EFS when first served with it.